# Design note: required contents and proof for filesystem operations on MCP Resources

This note describes what the Model Context Protocol (MCP) Filesystems Working Group has to settle before its work on Resources counts as successful, and how the result is to be demonstrated.

## How the requirements grew

The group's first charter was dated 2026-08-24. On 2026-09-10 its scope widened to filesystem semantics, and on 2026-10-27 typed errors joined the resource scope together with search and bulk reads.

## Four things the accepted work must contain

1. **A recorded conclusion on `seek`.** The group is to investigate whether the protocol can support the operation, and the outcome has to be written down.
2. **An optimistic concurrency control mechanism.** This covers how two writers avoid a lost update and how a client creates a resource under a create-if-absent precondition.
3. **A set of typed errors.** As of the 2026-10-27 charter, a missing resource returned the generic `-32602` (Invalid Params). Typed errors are meant to let a client handle a failure the same way across servers.
4. **Specified interaction with change notification and caching.** The named touchpoints are the `notifications/resources/updated` notification, the time-to-live field `ttlMs`, the cache scope field `cacheScope`, and the `lastModified` annotation.

## Evidence from implementations

Specification text is only part of the bar. No fewer than two Tier 1 SDKs must carry reference implementations. In addition, the adopted operations have to be exercised by two independent server implementations working against one common client.